The Browser preview in Claude Desktop's Code sessions changed its dev server approvals twice in August 2026. In v1.26832.0 (2026-08-06), the "Always allow" option was removed: each new server start asked for approval, and a crashed server asked again instead of restarting silently. In v1.28929.0 (2026-08-11), scheduled-task runs and other unattended sessions lost the ability to start dev servers there, while other sessions began approving each distinct dev server command once rather than on every start.